**How do I see which service accounts belong to one of our workspaces, and put another one in? I'm new to the Anthropic TypeScript SDK.**

Both operations live on `client.organization.workspaces.serviceAccounts`, and both take the workspace ID as their first argument, followed by a params object.

```ts
const page = await client.organization.workspaces.serviceAccounts.list(workspaceID, { ...params });
const member = await client.organization.workspaces.serviceAccounts.add(workspaceID, { ...params });
```

The `list` method sends GET /v1/organizations/workspaces/{workspace_id}/service_accounts and gives back a `ServiceAccountWorkspaceMembersPageCursor`. The `add` method sends a POST to that same path and returns a `ServiceAccountWorkspaceMember`. In other words, reading the workspace's service accounts and adding to them use one URL and differ only in the HTTP verb.